A teacher who builds a practice app for essay feedback has a scoring step that returns one number per answer. Many answers land at 0.6, and she can't tell whether they were wrong, messy or too long.

The eval health checklist (`references/audit.md`) in the eval-audit-and-sweep skill, from the "Picking the Right Model" workshop in Anthropic's cwc-workshops GitHub repository, calls the remedy atomic checks. Where a grader (the function that turns a model output into a score) assesses independent properties, each one gets its own binary check instead of a share of one blended number. The checklist says separate checks are more reproducible, easier to calibrate and more diagnostic: {correct: yes, formatted: no, concise: yes} tells much more than 0.6. When a model does the grading, it prefers a separate, independent LLM call for each property, so correctness, formatting and concision would take three calls.